**What kind of job are dynamic workflows in Claude Managed Agents for? I honestly can't tell whether cross-checking dozens of sources qualifies.**

It qualifies. Dynamic workflows target three shapes of work: tasks with many pieces, work that can go in parallel, and long tasks that should finish sooner. The agent writes a workflow, a program that runs many agents in phases, and the server carries it out as a workflow run.

Enable them with `multiagent: {"type": "multiagent_20261001", "workflows": {"type": "enabled"}}` (beta header `managed-agents-2026-04-01`; not accepted on Amazon Bedrock). The agent starts a run when its `system` prompt says the task calls for one, so name cross-checking many sources there. You can follow the run phase by phase and read each of its threads. Set a session budget, since every agent in a run uses tokens.